**Q: I'm new to this. What needs to be settled before the catalyst-calendar skill starts collecting events?**

The first step of the catalyst-calendar skill, from the equity-research plugin in anthropics/financial-services, has Claude define the coverage universe, which is the scope of what will be tracked. Four things go into that scope. One is the list of companies, given as tickers or names. Another is the sector or industry focus. Then comes a yes-or-no choice on whether to include macro events such as Fed meetings, economic data and regulatory deadlines. The last is the time horizon, which the skill frames as the next 2 weeks, month or quarter. Gathering the catalysts themselves follows in step two.